**Artifact comment replies while in plan mode**

*Plan mode is on. I @claude'd a comment on my artifact. Nothing posted. Broken?*

It's working as designed. In Claude Code's plan mode, Claude pauses its replies to comments on an artifact, the web page your session published to claude.ai. The session shows `Comments are waiting on Artifact: <name>`, although that notice may not appear for each comment you send.

Getting a reply takes two steps: leave plan mode, then ask Claude to read the comments and reply. Switching modes alone isn't enough, because Claude holds off until you ask. This behavior belongs to the automatic comment watching in Claude Code v2.1.228 and later, where the permission mode governs how Claude handles a comment sent to it.